**We run one MCP tunnel on two clusters and want to retire one. Will that break the connectors people already use in claude.ai?**

The removal procedure leaves them in place. In Claude Enterprise, one MCP tunnel can be served by several clusters or hosts, each running its own install of the tunnel stack. The procedure for removing a cluster or host takes away only that single install. The tunnel and its connectors stay.

That procedure applies only while another install remains. If the cluster or host that you are retiring is the last one serving the tunnel, remove the tunnel itself instead. With two clusters, retiring one is an install removal. Retiring the survivor later is a tunnel removal.